**One team here deploys on Microsoft Foundry, another on Bedrock's `bedrock-runtime`. Is preserved thinking still in preview on either of those?**

No, it is stable on both. Preserved thinking, which decides whether a supported Claude model such as Claude Opus 5.6 can use thinking blocks returned from earlier turns, has stable status on each of these platforms:

- Claude API
- Amazon Bedrock
- Amazon Bedrock (`bedrock-runtime`)
- Claude Platform on AWS
- Claude Models on Google Cloud (Anthropic managed)
- Claude Models on Google Cloud (Google managed)
- Microsoft Foundry

One detail does vary between them. Thinking blocks from some models are tied to an account, and what counts as your account depends on the platform.